**Q: I'm new to prompt caching with the Claude API. How should I lay out my request so it gets cached?**

Sort your content into what stays the same and what varies. The instructions and documents that you send every time go at the start of the request. Add `cache_control` to the last block you want cached, since the API caches everything from the beginning through that block. Whatever changes between requests, such as the customer's question, goes at the end, after the marker. For a returns support app, the order would be:

1. The instructions
2. The returns policy, carrying `"cache_control": {"type": "ephemeral"}`
3. The customer's question